Contributors to the Model Context Protocol need three dates: when priorities get set, when a proposal can get a decision, and when an implementation has to be ready. Earlier rules did not fix them. MCP's proposal (SEP) guidelines covered sponsorship, review, acceptance and finalization with no link to a repeating release calendar, and the SDK tiering policy left the timeline for pre-release Tier 1 support to be agreed for each release. Explicit milestones that close both gaps are the purpose of SEP-3398, accepted 2026-10-14.